**`domain_read_only` covers both updates and deletes**

`domain_read_only` is the Claude Tag API's refusal to update or delete a read-only domain entry in a Bundle. It has status `400` and this message:

```text
the Bundle Domain is read-only
```

Edit or remove the entry in claude.ai. An entry that claude.ai doesn't list is a matter for your Anthropic account team. The Claude Tag API is in beta, for Claude Enterprise organizations only.